Static application security testing (SAST) tooling is widely available, according to a practical tip in Anthropic's "Preparing your security program for AI-accelerated offense." Anthropic means tooling that runs as a continuous integration (CI) action with OWASP Top 10 and language-specific rule sets, offered both as open source and built into code hosting platforms, with CodeQL on GitHub the most common starting point. For build provenance, the tip notes that OpenSSF publishes a reusable workflow producing SLSA Level 3 attestations from GitHub Actions, and that adopting it is significantly less work than the SLSA spec suggests.